# Review checklist for Zoom Meeting SDK code on Windows

These checks come from the zoom-meeting-sdk-windows skill, part of the partner-built Zoom plugin in Anthropic's knowledge-work-plugins repository. They apply to C++ projects that use the Zoom Meeting SDK for Windows in Visual Studio.

**Are the first includes in the right order?** The skill says the build fails otherwise. `<windows.h>` goes first and `<cstdint>` second, since the SDK headers use `uint32_t`. Other standard headers follow, and then `<zoom_sdk.h>`.

**Does the audio header precede the participants header?** `meeting_service_components/meeting_audio_interface.h` must appear before `meeting_service_components/meeting_participants_ctrl_interface.h`, or build errors result.

**Is the authentication listener complete?** A class implementing `IAuthServiceEvent` needs all 6 pure virtual methods:

- `onAuthenticationReturn`
- `onLoginReturnWithReason`
- `onLogout`
- `onZoomIdentityExpired`
- `onZoomAuthIdentityExpired`
- `onNotificationServiceStatus`, which the skill's example wraps in `#if defined(WIN32)`

**Are both linker settings filled in?** Linker → General → Additional Library Directories should read `$(SolutionDir)SDK\$(PlatformTarget)\lib`, and `sdk.lib` should be listed under Linker → Input → Additional Dependencies.

**Is a Windows message loop running?** Without one, the skill warns, SDK callbacks never fire, and that includes the authentication callback expected after `SDKAuth`. The skill's loop repeats until a `done` flag is set. Each pass empties the queue with `PeekMessage(&msg, NULL, 0, 0, PM_REMOVE)`, sends every message through `TranslateMessage` and `DispatchMessage`, and then pauses for 100 milliseconds using `std::this_thread::sleep_for`.